**Forward slashes and escaped backslashes on Windows**

Forward slashes (`/`) and escaped backslashes (`\\`) are the two path styles to use on Windows when giving a server path to the TypeScript client from the Model Context Protocol (MCP) "Build an MCP client" tutorial. Either format works, and both lines below launch the same Node.js weather server:

```bash
node build/index.js node C:/projects/weather/build/index.js
node build/index.js node C:\\projects\\weather\\build\\index.js
```

The first `build/index.js` is the client, and the path after the second `node` is the server.